**Design interview scenario: launch hour for a manual-lookup assistant on Claude Opus 5**

*Prompt.* An assistant answers questions about product manuals through the Claude API. It caches each manual with prompt caching and sends requests in fast mode (`speed: "fast"`). The organization already runs heavy standard-speed traffic on Claude Opus 5. What can go wrong in the first minutes?

*A strong answer checks access first.* Fast mode for Claude Opus 5 is in research preview. Skipping the access request is possible only for models that have a default fast mode rate limit, on usage tiers that qualify, so the candidate verifies this before launch.

*It expects 429s below the token limits.* A ramp limit caps the speed at which token usage on a model grows, and it can apply to any model. A steep climb can produce 429 errors while usage is under the input and output tokens per minute limits, and a burst within a few seconds can qualify.

*It discounts the existing traffic.* Fast mode has ramp limits separate from those for standard-speed use of the same model, as well as separate rate limits. Standard-speed history on Claude Opus 5 doesn't raise the fast mode ramp limit.

*It knows when caching helps.* Tokens read from the cache are excluded from a ramp limit, while cache writes and uncached input are included. At launch the manuals are being written to the cache, so they count. Later reads of them don't. Output tokens are counted separately from input, so a high cache hit rate does nothing for a surge of long answers.